**What does the "data controls API" control?**

*The name is vague. Is it a general settings API for Claude on Google Cloud?*

It's narrower than that. Added in beta on November 24, 2026, the data controls API set two things for your project on Google Cloud's Agent Platform: the Cloud Storage buckets and the Cloud KMS keys that Enterprise Frontier Safeguards (EFS) uses. EFS is the beta Zero Data Retention offering for eligible organizations, in which encrypted copies of prompts and responses go to a bucket in your own cloud account. The API wasn't fully self-serve, because setting a key or a bucket needed Anthropic's approval. Allow for that approval when you schedule a change.